Simple, familiar tasks in Claude Code should not consume a large amount of time, turns, tool calls or document reads. To find how little they need, a developer starts from a run already completed at the default setting, repeats the task one step lower, and compares quality. Each unchanged result justifies one more step down, and the descent ends when quality noticeably changes. The setting being stepped down is the effort level, which governs how hard the model works.